A clinical study that reaches its planned completion closes out as follows: once the final participant has finished the final visit, data collection and entry are completed, outstanding queries are cleared and the database is locked. The statistical analysis and the final study report follow, every site has a close-out visit, and the records go to archive. This account of planned closure, as opposed to early termination, is from the clinical-trial-protocol skill that Anthropic includes in its anthropics/healthcare GitHub repository.